`thinking.block_binding` has no effect on a Claude model that lacks preserved thinking, the feature that matches each replayed `thinking` block against the conversation that produced it. Under the beta header `thinking-binding-controls-2026-08-01`, and with a thinking type that allows it, such a model accepts the object as a no-op. The response still reports blocks dropped by the model check, a separate check that decides whether the current model can read a block at all. Thinking type `"disabled"` remains a 400 with this object on every model.